No special handling is needed based on who wrote a Skill. Whether the package of instructions, metadata and optional scripts or templates came from Anthropic or from a developer's own team, Claude on a supported model like `claude-opus-5` picks it up automatically once two things are true: it is available in the environment, and the request makes it relevant. Anthropic's packages are the pre-built kind and a developer's are the custom kind, and together they make up Agent Skills.